# Overreadings to avoid in the effective settings response

Setting names in the Claude Compliance API response from `GET /v1/compliance/organizations/{organization_id}/settings` invite quick conclusions. Each claim here goes further than the value supports.

**"Retention is 30, so every Claude Tag session is gone after 30 idle days."** The integer `claude_in_slack_session_retention_days` marks the point at which inactive sessions can be deleted, and some are kept longer. Turning Claude Tag off does not suspend it. A null value indicates that the "Retention policy" setting for Claude Tag is off.

**"`product_feedback_enabled` is true, so feedback reaches Anthropic and ratings work."** True means the organization allows product feedback and user research invitations, yet feedback can be blocked for another reason, for instance a customer-managed encryption key. Response ratings are reported by `claude_ai_feedback_collection_enabled`. Admins see the label "Product feedback" in the Claude Console and "Product feedback and research" in Claude Team and Enterprise.

**"`location_metadata_enabled` tells me where inference happens."** It reports whether Claude can use members' approximate location at the level of city or region. Whether inference is confined to the United States is the job of `us_only_inference_enabled`, which is reported for Claude Enterprise organizations.

**"The comparison window shows that Security Center is on."** `security_posture_comparison_window_days` gives the number of days of changes Security Center is set to show, 7 or 30. The on or off state of the page is `security_posture_page_enabled`.

**"`office_agents_otlp_export_configured` gives me the endpoint."** It is a Boolean stating whether an OpenTelemetry endpoint is set for Office agents monitoring. Similarly, `voice_mode_enabled` states whether the organization's setting for voice mode is on, without reflecting limits from a member's role.